Kofi is about to have Claude restructure a database layer remotely. He wants to read the approach before any file changes. In his terminal he usually approves actions by hand, and he looks for that option online without finding it.

Claude Code cloud sessions offer three permission modes, which set what Claude may do without asking. At claude.ai/code he opens the input box's **+** menu, selects **Permission mode**, and chooses one:

- **Plan**: Claude suggests an approach and holds off editing files until he approves.
- **Accept edits**: Claude runs most shell commands and makes most file edits without asking.
- **Auto**: a classifier reviews Claude's actions in his place, unless his organization has turned auto mode off.

Plan fits this job. Manual and Bypass permissions aren't offered in cloud sessions.